A teaching assistant notices a girl who asked one question, nodded at the answer, and still looks lost but won't raise her hand again. Adam Webster, architect of RileyBot, describes this moment: kids are brave enough to ask, "But if you get an answer and you still don't understand, it can feel incredibly daunting to put your hand up again. With RileyBot, you can ask again without judgment." Eventually the student understands, which he calls huge for kids. RileyBot is a Claude-powered learning assistant for K-12 students, and Anthropic's case study says it removes three common learning barriers: fear of asking questions, waiting for teacher assistance, and the need for personalized support. The case study credits this with more confident students and more effective educators.